**`Enabled` twice, with the command run**

`Enabled` in the **Auto mode server** row of Claude Code's `/status`, seen both before the first prompt and after Claude's reply, with the requested shell command having run, means the LLM gateway is returning `safeguard_results`, the response field used by auto mode's server-side checks. The result has two limits. It covers streamed responses only, so the operator still checks how the gateway handles the same fields in non-streaming responses. Checking tool-use IDs as well requires comparing a logged request and its response on both sides of the gateway.